**Q: I figured OneDrive is where the Brand Voice plugin expects to find our finalized brand documents. True?**

Not quite. What Tribe AI's Brand Voice search strategies say about OneDrive is that its shared folders may contain working drafts of brand materials. Within Microsoft 365, the place they name as the most common location for brand docs is a marketing or communications SharePoint site, which the discover-brand skill checks first. OneDrive is still searched, with two suggested patterns: "brand" files in shared OneDrive folders, and a "style guide" that has been shared with the organization.